To make a code-review agent hurry, a developer put a line in the system prompt saying how many seconds had passed, and his loop rewrites that line before each Claude API request. Since then, his cached prompt has stopped matching.

Prompt caching depends on the earlier part of the request, the cached prefix, staying the same. Rewriting the clock in earlier content changes that prefix on every turn. Uncached input tokens add to time to first token, so the clock works against its own purpose.

Elapsed time should be appended after the newest user message and never added by editing earlier content. If the review has a time limit, the elapsed time is shown against it, for example "40 seconds elapsed of 120". Everything before that point remains as sent, so the cached prefix still matches.